**A checkpoint between event and action**

After an MCP client receives an event and before the agent executes an action because of it, there is a point where rules can be applied. Supporting a policy check at that point is a SHOULD-level recommendation for clients. Which language expresses the rules is left to the application, since the protocol does not concern itself with it. The recommendation is part of the governance guidance in SEP-3415, the Events extension proposal for the Model Context Protocol, created on 2026-10-05.